# A reference tour of the `commercial-legal/` directory

Anthropic's claude-for-legal GitHub repository keeps the Commercial Counsel plugin, which handles in-house commercial contracts workflows, in a directory named `commercial-legal/`. This reference goes through its contents.

**Individual files**

- `.claude-plugin/plugin.json`
- `.mcp.json`, which configures the four connectors that ship with the plugin. Ironclad covers contract lifecycle management. DocuSign covers signature status and envelope tracking. Slack is used to search messages, read channels and find discussions, and Google Drive to search, read and fetch documents.
- `CLAUDE.md`, the team practice profile, which cold-start writes and the user edits
- `README.md`
- `hooks/hooks.json`

**The `agents/` folder**

Three files live here: `renewal-watcher.md`, `deal-debrief.md` and `playbook-monitor.md`.

**The `skills/` folder**

Eleven skills each have their own subfolder:

1. `cold-start-interview/`
2. `review/`
3. `review-proposals/`
4. `vendor-agreement-review/`
5. `nda-review/`
6. `saas-msa-review/`
7. `renewal-tracker/`, which contains `references/renewal-register.yaml`
8. `escalation-flagger/`
9. `amendment-history/`
10. `matter-workspace/`
11. `stakeholder-summary/`

**Where a team's configuration is stored**

The practice profile is a plain-English document describing how the team works. For a team using the plugin, it is stored at `~/.claude/plugins/config/claude-for-legal/commercial-legal/CLAUDE.md`. Updating the plugin does not remove it, since the file at that path survives plugin updates.